# Briefing: What to Check Before a Zoom Integration Goes Live

**Origin.** This checklist comes from the testing and development guide of the Zoom plugin, a partner-built plugin for Claude kept in Anthropic's knowledge-work-plugins GitHub repository. The guide titles it "Before Going Live."

**The eight items, in the guide's words:**

1. Test OAuth flow end-to-end
2. Verify webhook signature validation
3. Test with multiple user types (host, participant, admin)
4. Handle rate limiting gracefully
5. Test error scenarios (invalid tokens, network failures)
6. Verify recording download permissions
7. Test SDK on all target platforms
8. Load test with expected user volume

**Items with named cases.** Two entries spell out what to cover. For user types, the integration should be exercised as a host, as a participant and as an admin. For errors, the named scenarios are an invalid token and a network failure.

**The API test that follows the list.** Directly after the checklist, the guide gives a short test of one meeting's life cycle. It makes three calls in a fixed order, first creating a meeting, then fetching it, then deleting it. Each call goes through `testAPICall`, the guide's helper that labels a call, runs it and logs whether it passed or failed:

```javascript
// Run tests
await testAPICall('Create meeting', () => 
  createMeeting({ topic: 'Test' })
);
await testAPICall('Get meeting', () => 
  getMeeting(meetingId)
);
await testAPICall('Delete meeting', () => 
  deleteMeeting(meetingId)
);
```

The get and delete steps both take `meetingId`, and every step is awaited before the next one begins.